"Now standing" is the marker that illustrative demos on Anthropic's Claude product overview page put on recurring tasks. One demo ends with "Now standing: after every meeting this week" and keeps a running action-item list. Another ends with "Now standing: Mondays before stand-up." In that one, Claude pulls last week's web, ad and channel numbers from Amplitude and Google BigQuery, compares them to the week before, flags anything that moved more than 10%, and builds a PowerPoint deck for the user to review. Both demos are shown on "Opus High."